# Porting note: moving a multiagent Claude Managed Agents definition between platforms

A team has an agent running on the Claude API and wants the same definition on other platforms. The agent coordinates other agents, a capability called multiagent orchestration, and its definition contains this block:

```json
{
  "multiagent": { "type": "multiagent_20261001" }
}
```

**What the block does today.** The `multiagent` block of an agent definition carries a `type`. The `multiagent_20261001` type lets one agent combine three mechanisms, each of which can be switched on or off:

- subagents, which take tasks that the agent delegates
- dynamic workflows, programs the agent writes to run many agents in the background
- an advisor, a model the agent consults for guidance while doing the work itself

With nothing but the `type` set, `subagents` and `workflows` are both on. Each also has `inline_agents` on, which is the setting for agents that the agent or a workflow defines itself.

**Where the feature runs.** Managed Agents is a beta product that uses the beta header `managed-agents-2026-04-01`, and multiagent orchestration is in beta on four platforms:

| Platform | Status |
| --- | --- |
| Claude API | Beta |
| Claude Platform on AWS | Beta |
| Claude Models on Google Cloud (Anthropic managed) | Beta |
| Amazon Bedrock | Beta, with restrictions |

**What changes on Amazon Bedrock.** The block above does not carry over. Bedrock accepts a single `type` value in the `multiagent` block, `coordinator`. The `multiagent_20261001` type is unavailable there, and so are advisor models, so a design that depends on advisor consultations has to change before it moves. The restriction is listed for Amazon Bedrock, which is a separate platform from Claude Platform on AWS even though both involve AWS.